# Design note: size and concurrency settings for a shared Claude Code configuration

**Goal.** Record which size-related Claude Code variables a team's `settings.json` sets under `env`, and why the others stay unset.

```json
{
  "env": {
    "CLAUDE_CODE_MAX_MCP_DESCRIPTION_LENGTH": "20000",
    "CLAUDE_CODE_MAX_TOOL_USE_CONCURRENCY": "4"
  }
}
```

**MCP description length: set.** This variable is measured in characters, not tokens, and covers the MCP tool descriptions and MCP server instructions that Claude Code sends to the model. Without it there are two limits: 4096 in general, and 16384 for the description of a tool loaded through tool search. A single value overrides both, so 8000 would raise the first limit while lowering the second. The team picked 20000 to raise both. It must be written in plain digits as a positive whole number, or the defaults return, and it requires v2.1.280 or later.

**Tool concurrency: set.** When `CLAUDE_CODE_MAX_TOOL_USE_CONCURRENCY` is absent, nothing caps how many tool calls from one of Claude's replies run together. The value 4 holds that to four at a time on v2.1.348 or later.

**Output tokens: unset.** Team members use different models, and the defaults and caps for `CLAUDE_CODE_MAX_OUTPUT_TOKENS` vary by model. The variable applies to most requests, and a number above a model's cap is reduced to that cap. A model ID that Claude Code can't match to a known model gets 32000 by default, with a ceiling of 128000.

**Context window: unset.** `CLAUDE_CODE_MAX_CONTEXT_TOKENS` replaces the window size Claude Code assumes for the active model. Its effect depends on how the model ID is resolved, so anyone who needs to correct the window for a gateway or custom model ID sets it individually.